A starter layout for a peer comparison has three parts: a title block, operating metrics and valuation multiples. In the sample technology version, the title lists Microsoft, Alphabet and Amazon, "As of Q4 2024", in USD millions. Operating columns are last-twelve-months (LTM) revenue, YoY growth, gross margin, LTM EBITDA and EBITDA margin; valuation columns are market cap, enterprise value, EV/Revenue, EV/EBITDA and P/E. Under each set of companies come an empty row, the median, the 75th percentile and the 25th percentile. This is the "Simple Version" template of Anthropic's comps-analysis skill in the financial-services repository.